An operations engineer keeps a script that refers to a stored secret for the company's billing service by its ID. The entry needs a clearer name, and she worries that deleting and recreating it would produce a new ID and break the script. The Claude API's beta Update Bundle Credential endpoint avoids this. It changes an existing credential of a Claude Tag Bundle, meaning a secret that the Bundle holds for an outside service, and the credential keeps its identifier. The path takes two IDs: `bundle_id`, which starts with `capp_`, and `credential_id`, which starts with `apc_`.

```bash
curl https://api.anthropic.com/v1/organizations/claude_tag/bundles/$BUNDLE_ID/credentials/$CREDENTIAL_ID \
    -H 'Content-Type: application/json' \
    -H 'anthropic-version: 2026-10-21' \
    -H 'anthropic-beta: experimental-claude-tag-2026-10-21' \
    -H "Authorization: Bearer $ANTHROPIC_API_KEY" \
    -d '{"display_name": "Internal billing API"}'
```

The method is `POST /v1/organizations/claude_tag/bundles/{bundle_id}/credentials/{credential_id}`.